Structured outputs, a Claude Platform feature, is the recommended route whenever Claude's reply has to be JSON conforming to a schema. Prompting is the alternative, reserved for cases that call for more flexibility than a schema allows. The prompt-based techniques include spelling out the format, supplying examples, grounding answers in retrieval, and prefilling the `Assistant` turn with the start of the reply. The last of these is unsupported on Claude 4.6 and later models and Claude Mythos Preview.